Marcus, a freelance developer looking after a client's online shop, asked for fixes to four security findings. Three came back as patches. For the fourth he got only a few lines of explanation, and he assumed that the job had crashed partway.

This outcome is part of how the Claude Security plugin for Claude Code works. Every patch that the plugin drafts goes to a reviewing agent, independent of the agent that wrote it, before delivery. That review has to vouch for three things about the patch:

* It addresses its one finding.
* It introduces no new vulnerability.
* It leaves behavior otherwise unchanged.

All three are required. If the review can't vouch for even one of them, the plugin writes a short note explaining why, in place of a patch. For the fourth finding, Marcus should read that note to learn why the review couldn't approve a fix.